### `head_limit` and `offset` in the `Grep` tool (Python Agent SDK)

`head_limit` and `offset` are optional integer inputs of `Grep`, the Python Agent SDK's regular-expression search tool. `head_limit` limits the output to the first N lines or entries. `offset` skips the first N lines or entries, and the skip happens before `head_limit` is applied. Two output keys report their effect: `appliedLimit` is present when `head_limit` truncated the result, and `appliedOffset` is present when an offset was applied.

```python
# Excerpt of the input
{
    "head_limit": int | None,
    "offset": int | None,
}

# Excerpt of the output
{
    "appliedLimit": int | None,
    "appliedOffset": int | None,
}
```